Matteo's firmware team hosts its code on GitLab. He borrowed a Claude Code status line script, the kind that reads session JSON on stdin and prints the bar at the bottom, from a friend on GitHub, and he assumes the review part needs rewriting.

It mostly doesn't. In a repository with a GitLab remote, Claude Code v2.1.234 or later fills the `pr` fields from the branch's open merge request, so `pr.number` is the merge request number. It also sets `pr.kind` to `mr`, a field that is absent for GitHub pull requests. For a merge request, `pr.review_state` is `approved` when GitLab reports it mergeable, `draft` for a draft, and `pending` for any other open state. Here `approved` therefore means mergeable.

```bash
#!/bin/bash
jq -r '.pr // empty |
  (if .kind == "mr" then "MR" else "PR" end) + " \(.number) \(.review_state // "")"'
```